**Switching members to another existing version without uploading**

No new upload is needed to put members of a Claude Enterprise organization on an older version of an organization-owned plugin, or on a newer one that was stored but never served. The switch adds nothing to the version history and is live for members before the call completes. Its cost is a pin that stays, with no removal in claude.ai or the Plugins API. Send `POST /v1/organizations/plugins/{plugin_id}` with `write:plugins`; in Python:

```python
client = anthropic.Anthropic()

plugin = client.organization.plugins.update(
    "plugin_01Hq3vX8kZcN2mB7pR4tY9wL",
    served_version_id="pluginver_01Jd5sK2nQ8wE4rT6yU1iO3p",
)

print(f"served_version_id: {plugin.served_version_id}")
```